Facing a significant trend, a company can invest early to shape the category and accept high risk for high reward. It can hold until customer demand shows early signs and then move fast, taking on less risk but finding it harder to stand apart. It can watch without spending and set triggers for action, or it can decide outright that the trend is irrelevant and write down the reason. Anthropic's competitive-brief skill, in its product-management plugin, names these options Lead, Fast follow, Monitor and Ignore.